**Don't rely on an HTTP library's built-in retries for `auth.claude.com`**

Automatic retries in an HTTP client may never fire when the Claude Platform OAuth beta's PAR (pushed authorization request) or token endpoint sends a `429` or `5xx` that has no string `error`. Your application should therefore send every retry itself, with backoff. This applies to requests other than a refresh, which is handled separately, and to statuses other than `501`, which means the endpoint is turned off. The delay before each attempt must be no shorter than the value of any `retry-after` header.